Elena writes firmware and uses Claude Code on Amazon Bedrock through her employer's gateway. On every turn the screen sits still, then the whole answer appears at once.

Two gateway behaviors combine to cause this. The gateway drops the `Content-Type` header, so Claude Code assumes the body is Amazon Bedrock's binary event stream. The gateway also re-emits the stream as server-sent events, a different format, so Claude Code can't decode the body. It falls back to a slower non-streaming path on every turn, and each response shows only once complete.

In that case, Elena sets an environment variable so Claude Code reads the body as server-sent events instead. In Bash or Zsh:

```bash
export CLAUDE_CODE_DISABLE_BEDROCK_CONTENT_TYPE_DEFAULT=1
```

The gateway's operators can also remove the fallback by forwarding the `InvokeModelWithResponseStream` response body and its `Content-Type` header unmodified.